Moving from a failed research goal to a worthwhile replacement takes six steps in Anthropic's Bio-Research plugin: (1) write down what was originally wanted, (2) name the specific reason for failure, (3) take stock of what current data and tools make possible, (4) generate three comparable goals, (5) analyze which has the most value, and (6) plan how to frame it for communication. This sequence is the framework for Comparable Goal Substitution, Strategy 2 of the Problem Inversion Strategies reference.